Vaisala Xweather, a weather plugin listed in the Claude marketplace on claude.com, offers two road weather tools and one map tool. The road weather tools are `xweather_get_roadweather` and `xweather_get_roadweather_routes`, with "roadweather" written as a single word in both names. The map tool is `xweather_get_raster_maps`. All three are part of the plugin's list of 21 tools.